Months after setup, a shift coordinator questions the shift times the plugin is using and asks which document they came from. Claude for Manufacturing keeps a table in the plant profile for this purpose, headed `### Documents read at setup`. It has one row per file from onboarding Step 2, so that a later run can tell where a value came from. The columns are File, Identified as, Fed and Status:

```markdown
| File | Identified as | Fed | Status |
|---|---|---|---|
| Fairview shifts 2026.pdf | Shift calendar | Step 4 | confirmed |
| scan_0412.pdf | Unidentified | - | on gaps list |
```

In this example the shift calendar fed Step 4 and was confirmed, while a scan that could not be identified fed nothing and went on the gaps list.